Code review at a brewery's stock-tracking project turns up a shortcut: the author discards the second return value of each creation call with an underscore and prints the new ID on the next line.

The Go SDK methods for Claude Managed Agents are meant to be checked. Both `client.Beta.Agents.New` and `client.Beta.Sessions.New` take a `ctx` as the first argument, followed by a params struct. Both return the created object together with an `err`. Code should test `err` before it reads values such as `agent.ID` or `session.ID`:

```go
ctx := context.Background()

session, err := client.Beta.Sessions.New(ctx, anthropic.BetaSessionNewParams{
    Agent:         anthropic.BetaSessionNewParamsAgentUnion{OfString: anthropic.String(agent.ID)},
    EnvironmentID: environment.ID,
})
if err != nil {
    panic(err)
}
fmt.Printf("Session ID: %s, status: %s\n", session.ID, session.Status)
```

The reviewer asks for the same check after the agent call, since the session is built from `agent.ID`.